An administrator at an engineering firm moved everyone's AWS files to `~/corp-aws`, including a single sign-on profile. Since then, staff who connect from Claude Desktop over SSH to a Linux server can't get Claude Code signed in to Amazon Bedrock. The server reaches AWS only through a proxy.

The move is responsible. `aws sso login` saves its token in `~/.aws/sso/cache` no matter which folder holds the profile. With a single sign-on profile in another folder, the Claude Code engine doesn't sign in on a host whose only route to AWS is a proxy.

The fix is to keep the single sign-on profile in `~/.aws`, on the host and on the device, rather than in another folder set through `inferenceBedrockAwsDir`. Host-profile sign-in requires Claude Desktop 7.37095.0 or later and a Linux or macOS host.